`thinking_delta` and `text_delta` are the two delta types to match when printing both reasoning and answer from a Claude stream in the Anthropic Python SDK. Both arrive in `content_block_delta` events. The first holds its content in `delta.thinking`, and the second holds it in `delta.text`. Iterating over `stream` itself gives access to the events.

```python
client = anthropic.Anthropic()

with client.messages.stream(
    model="claude-opus-5-6",
    max_tokens=20000,
    thinking={"type": "adaptive", "display": "summarized"},
    messages=[
        {"role": "user", "content": "Plan a no-downtime move of a 2 TB orders table."}
    ],
) as stream:
    for event in stream:
        if event.type == "content_block_delta":
            delta = event.delta
            match delta.type:
                case "thinking_delta":
                    print(delta.thinking, end="", flush=True)
                case "text_delta":
                    print(delta.text, end="", flush=True)
```